**Turning off operator-only authentication: what it protects against**

Operator-only authentication is the Linked billing default (Claude Platform OAuth, beta) under which your operator service account bills a linked customer by naming their user profile, without their token. You can turn it off once every customer's requests use their own OAuth access token. From then on, a customer can be billed only through that customer's token, so a bug that names the wrong user profile can't bill the wrong customer.